**ECDSA P-384 in MCP tunnel release 3.0.0**

ECDSA P-384 is the algorithm and curve used by a certificate authority (CA) that the setup component creates in release 3.0.0 of the Claude Enterprise MCP tunnel stack. The statement concerns CAs generated by that component. The setup component itself runs from the proxy image `tunnel-gateway`, which is at version `v1.0.0` in this release.